**Troubleshooting the Function Health Connector in Claude**

The Function Health connector is a remote connector through which Function members securely view lab test results, ask health questions, and get nutrition plans in Claude. It is available to Claude Pro, Max, and Ultra users in the United States. The situations below can look like faults but reflect how the integration works.

**I can't finish setup on my phone.**
The initial connector setup cannot be completed from the Claude Mobile app. Switch to Claude.ai or the Claude Desktop App, open Settings > Connectors, find "Function Health", and click "Connect". Then follow the instructions and log in with your Function credentials.

**Claude asks for my consent before using another connector.**
This is intended. In a conversation where Function data is being discussed, you are required to consent to each integration. The step protects sensitive health data from being shared inadvertently with your other integrated connectors.

**A new conversation doesn't draw on the health details from an earlier chat.**
Claude's memory feature was designed so that sensitive health data is not used in future conversations.

**A new conversation still seems aware of what I care about.**
That is the other half of the same design. Memory leaves out the sensitive health data while keeping your areas of concern in mind, so that they can inform your conversations.